Who owns an approval from Anthropic when the approved company uses Claude by way of your platform? The company does. Carrying that customer's Claude API traffic doesn't make the approval yours, since it is tied to the end customer and not to the platform in between. This holds for approvals to Anthropic programs, of which the Cyber Verification Program is one.